**Moving the pointer and letting go of the button**

Repositioning the pointer and releasing a mouse button are two separate operations in the Claude Messages API browser toolset. When the pointer has to travel to a point in the viewport with no click, the block to use is `BrowserMouseMoveToolUseBlock`, whose `name` is `"mouse_move"`. Letting go of the left button at a viewport coordinate is the job of `BrowserLeftMouseUpToolUseBlock`, whose `name` is `"left_mouse_up"`.